**Capabilities**, a Claude Console settings page at platform.claude.com/settings/capabilities, gained a web fetch switch on October 20, 2026. An organization admin could use it to turn web fetch off for the whole organization. With the switch off, a Messages API request that included the web fetch tool failed with a 400 error. The condition was the presence of the tool in the request.